**Q: Got a 409 creating a federation rule in the Claude API. Cause? Also, can I call it "Prod Deploy Pipeline"?**

`POST /v1/organizations/federation_rules` returns 409 when the `name` duplicates an existing one, because rule names must be unique within the organization. Pick a name that no other federation rule in your organization uses.

"Prod Deploy Pipeline" doesn't fit the format. The `name` field is a slug identifier made of lowercase letters, digits and hyphens, from 1 to 255 characters long, so capitals and spaces are out. A valid version looks like this:

```json
"name": "prod-deploy-pipeline"
```

For a friendlier label, use the optional `description` field, which takes free text of up to 2000 characters.